**One prerequisite depends on Anthropic's approval**

An administrator planning to add a customer-managed encryption key (CMEK) on Claude Platform should know that one prerequisite is a decision by Anthropic: the organization must be approved for Access Transparency. Two further organization-level conditions sit beside it, namely that the Compliance API is on and that CMEK itself has been turned on for the organization. With all three in place, the organization-level requirements for the Admin API's key setup calls are met.